**Request scope and turn scope: comparing three Claude API controls**

Agents that think and call tools have two units of work. A *request* is one call to the Claude API. A *turn* is everything Claude does for one response, which in a tool loop can mean many requests, since each user message with tool results extends the same turn. Three controls attach to these units in different ways.

| Control | Scope | Role |
| --- | --- | --- |
| `max_tokens` | One request | A limit enforced again on every request |
| Task budget | The whole turn | A target given to Claude |
| `thinking` field | One setting per turn | Configures Claude's thinking |

**`max_tokens`.** Consider a code-fixing agent on Claude Mythos 5.1 that reads a file, runs tests, edits, and runs tests again before reporting. Each of those requests gets the full `max_tokens` allowance. More tool calls bring more allowances, so the value says nothing firm about the turn's total. Developers who read it as a cap on the agent's whole job have picked the wrong scope.

**Task budget.** When the concern is the job from first call to final report, the task budget is the matching feature. It tells Claude what to aim for across the turn. It complements `max_tokens`, which still applies to each request.

**`thinking`.** This field determines how Claude reasons. What a given value does depends on the model, and display defaults shape how the thinking is shown. It is a poor tool for trimming a turn that is already running. A change between a tool call and its result raises no error, but the API serves that request with thinking off, can strip thinking blocks that would make the turn invalid, and misses cached messages. The safe moment to change it is after the turn finishes.